**Q: Is there one scope that lets a key read everything in the Compliance API, or must I collect them endpoint by endpoint?**

There is one: `read:org_audit`. It is a read-only audit scope, and it covers every Compliance API read endpoint. That is why the 403 message from any read endpoint includes it in the `Needed one of:` list next to the endpoint's own scope. The Activity Feed, for example, responds like this to a key with neither:

```text
Missing required scopes. Got: ['read:compliance_user_data'] Needed one of: ['read:compliance_activities', 'read:org_audit']
```

Either listed scope satisfies that request. The coverage stops at reads. A delete endpoint names the scope it requires after `Needed:`, and a read-only scope does not stand in for it.